**Q: My laptop's Claude Desktop updated, but the SSH host still has older preinstalled binaries. How far behind can they be?**

Where a host lacks the device's own version of a preinstalled program, Claude Desktop (19.39161.1 or later) runs the newest older version that it accepts:

* **Claude Code**: the last number can be up to ten below the device's own, but nothing before 2.1.347.
* **The remote server**: it must have shipped with a Claude Code version in that range.

Claude Desktop 20.3155.0 through 20.12914.0 accept a wider Claude Code range, 2.1.347 through 2.1.358. Plan for ten in later releases. The host needs an accepted version of both programs for the device to connect.